**Finding the most relevant document for a question with `voyage-4`**

To pick the passage in a small corpus that best matches a question, convert everything to embeddings (vectors that capture semantic similarity) and compare them. Using Voyage AI's Python package, the corpus is embedded as documents and the question as a query. A dot product yields one score per passage, and the position of the highest score identifies the winner. This technique is called nearest neighbor search.

```python
import numpy as np
import voyageai

vo = voyageai.Client()

def most_relevant(documents, query):
    doc_embds = vo.embed(documents, model="voyage-4", input_type="document").embeddings
    query_embd = vo.embed([query], model="voyage-4", input_type="query").embeddings[0]
    similarities = np.dot(doc_embds, query_embd)
    return documents[np.argmax(similarities)]
```